**Where does a raw JSON schema sit inside `anthropic.MessageNewParams` in the Claude Go SDK? I keep getting the struct nesting wrong.**

It sits three fields deep: `OutputConfig`, then `Format`, then `Schema`. `OutputConfig` takes an `anthropic.OutputConfigParam`, its `Format` takes an `anthropic.JSONOutputFormatParam`, and that struct's `Schema` takes a `map[string]any`:

```go
OutputConfig: anthropic.OutputConfigParam{
	Format: anthropic.JSONOutputFormatParam{
		Schema: map[string]any{
			"type": "object",
			"properties": map[string]any{
				"title": map[string]string{"type": "string"},
			},
			"required":             []string{"title"},
			"additionalProperties": false,
		},
	},
},
```

That fragment turns on structured outputs, which make Claude's response follow the schema. Keep `additionalProperties` set to `false` on every object, and strip unsupported features, since they return a 400 error. If you want the SDK to transform a map schema for you, pass it through `BetaJSONSchemaOutputFormat()`, which belongs to the beta API.